**Q: The containers in the anthropics/claude-quickstarts self-hosted sandbox demos are short-lived, so I figured their storage disappears when a session ends. Then why is my disk full of Docker volumes called `shs-ws-*` and `shs-mem-ws-*`?**

A: The containers exit, but their storage stays. Those are the per-session `/workspace` volumes, and the demos never remove them automatically. They accumulate as sessions come and go, and they can fill the disk. Cleaning up is a manual job: find the volumes matching `shs-ws-*` or `shs-mem-ws-*` that belong to dead sessions and delete them with `docker volume rm`. The runbook's instruction covers the dead sessions' volumes only, so confirm a session is finished before removing its volume.